SEP-1686, the Model Context Protocol (MCP) Tasks proposal created on 2025-10-20, promised reduced implementation overhead for server authors wrapping an existing workflow system. It stated that they don't need to build new state management, persistence or monitoring infrastructure, and can concentrate on mapping their existing APIs to tasks. The workflow service goes on managing its own state. The alternatives the proposal sought to avoid were offloading polling to an agent and building MCP servers that do nothing but poll other services.